# How Claude Desktop judges a per-user OpenSSH client

From version 4.4212.0, Claude Desktop on Windows accepts an OpenSSH client installed under a user's `AppData\Local` folder for SSH remote sessions. An administrator names it in machine policy with `sshClientPath`, using a path that starts with `%LOCALAPPDATA%\`, and sets `sshTransport` to `system-openssh`. The arrangement is for devices with one user. It carries a risk, because the user or any program running as the user can replace the client.

Although the path is written with the variable, the location doesn't follow the environment. Claude Desktop searches `AppData\Local` beneath the user's profile folder, and redirecting `LOCALAPPDATA` to another place doesn't change that. The profile folder has a limit of its own: one that is a UNC path is refused. Organizations that use profile containers should test a single device first.

The app's privileges form a separate condition. The per-user client works only when Claude Desktop runs without administrator rights. Starting the app as administrator gives it those rights, and so does running it under the built-in Administrator account. An administrator whose device has User Account Control turned off also runs the app with them.

An unmet condition leads to the card "Ask your IT team to fix the configured SSH program". Its **View details** view may include a `Claude needs:` line, which is the first thing to read. Without that line, the `ssh:` line is the guide. Seeing `%LOCALAPPDATA%` there means that Claude Desktop rejected the configured value. The reason is written to `ssh.log` in the logs directory, in the last line that contains `sshClientPath begins with`.